**One of my users can't sign in to the Microsoft 365 connector in Claude. Where do I start?**

Work through four checks:

1. Confirm that the account is tied to a Microsoft Entra tenant. A personal Microsoft account isn't, and personal accounts aren't shown on Team and Enterprise plans.
2. Confirm that the member's Microsoft 365 license is active.
3. Confirm that admin consent has been granted. A Microsoft Entra Global Administrator authorizes the integration once for the tenant, either through Claude's connection flow or manually in Microsoft Entra ID.
4. Check whether a Conditional Access policy in your tenant is blocking the connection. Such a policy can pass the member's own sign-in and still block the connection afterward.